**Recognizing an RBAC Role record from the Claude API**

A JSON object with `"type": "rbac_role"` and an ID like `rbac_role_016J8xVtKpDq3Wy9ZmN2hR4s`, which begins with `rbac_role_`, describes a role-based access control (RBAC) Role. One example carries the `display_name` "Project Editor" and a nested `source` of `{"type": "built_in"}`, so two different `type` keys appear: one at the top level and one inside `source`. These values come from the example response of Get RBAC Role (`GET /v1/organizations/rbac_roles/{rbac_role_id}`), a Claude API endpoint restricted to Claude Enterprise organizations.